# Configuration review: a Claude Tag plan for partner channels

An admin on the Team plan proposed the setup below for Claude Tag in Slack Connect channels, the Slack channels shared with another company. Reviewer comments follow each item.

**Proposal 1: "Set How should Claude work in channels with guests to Full access so Claude is more capable with partners."**
This gains nothing in those channels. Access there is capped at channel-only access, so **Full access** and **Channel only** give Claude the same limited reach. Use **Channel only**.

**Proposal 2: "Change it on the Slack page; it only touches partner channels."**
It touches more. An Owner or a Claude Tag admin can set the value on the **Advanced** tab of the **Slack** page, a workspace's page or one channel's page under **Claude's access > Channels**, and it also governs that scope's channels with guests. The reverse holds too: a scope already on **Channel only** or **Full access** for guests is answering in its Slack Connect channels.

**Proposal 3: "The bundle we attached to the channel last year predates sharing, so it won't apply."**
It will. A bundle attached directly to the channel applies regardless of when or by whom it was attached, unless it's set to apply only in channels with guests. Claude can use its connectors and repositories for the other company's people.

**Proposal 4: "If we change our minds, Restrict to your organization shuts partners out."**
That Team toggle doesn't always require sign-in in Slack Connect channels, for either company's people. To stop answers, set the guest setting to **Restrict** on the **Slack** page and on each workspace or channel page with its own value. Claude then goes quiet in the channels with guests covered by those pages as well.